Sorting the callers in your encryption key's audit log should leave two groups: your own team, and the single identity that the setup page for your key's service names. This holds for customer-managed keys in the Enterprise Frontier Safeguards beta on Claude Platform, and anything outside the two groups goes to your Anthropic account team. In AWS CloudTrail, recognize Anthropic's identity by a `userIdentity.principalId` ending in `:anthropic-cmek` together with `userIdentity.accountId` `915198916910`.